**Q: New to this: when my analyzer finds failing cases in a Claude app's eval, should it copy those examples into the prompt so the model learns them?**

No. In a hill-climbing loop, the analyzer is the part that reads failed train cases and proposes the next change. The failing cases serve as evidence: the analyzer cites the specific traces that motivate its proposal. The prompt edit itself describes the behavior that went wrong, without the content of those cases. For instance, if several traces show the app answering before calling a search tool, the edit addresses that habit in general terms, and the users' questions from those traces stay out of the prompt.